An administrator who blocks `api.anthropic.com` on the network can still let Claude Desktop check for new versions by pointing its update feed at `releases.claude.com`. Two hosts then need to be open: `releases.claude.com` for the feed and `downloads.claude.ai`, from which the installer continues to download. The managed-configuration setting for this is `updateViaUpdatesHost`, a boolean that is `false` by default and is supported from Claude Desktop 1.26832.0 onward. In the app its label reads "Check for updates on releases.claude.com".